**The `build-agent` skill**

`build-agent`, a skill in the Claude for Small Business plugin, turns a task the owner keeps doing by hand into a named, reusable skill. The owner can then trigger the resulting workflow by name or put it on a schedule. To learn the task, `build-agent` either watches the owner do it once or listens to the owner describe it.